Code on your own compute, or code in the new version of projects (beta), goes without the key you stored in Claude for a plugin's website. A shared chat doesn't use it either. The case that does work is cloud code in a chat that is yours and unshared, which is the scope of a saved API key for a site used by a Claude Science plugin.